Rafael must hand a reviewer a full list of settings for a Claude Desktop rollout that limits what staff can connect while Anthropic can still support it. He builds the list from the Restricted security profile for Claude Desktop on third-party (3P), an example set of configuration keys:

- `deploymentOrganizationUuid`: `<your-org-uuid>`
- `deploymentMode`: `3p`
- `disableDeploymentModeChooser`: `true`
- `disableNonessentialTelemetry`: `true`
- `disableNonessentialServices`: `true`
- `isLocalDevMcpEnabled`: `false`
- `isDesktopExtensionEnabled`: `false`
- `allowedWorkspaceFolders`: `[{"path":"~/Documents/Claude"},{"path":"~/Claude/Projects"}]`
- `allowedEgressHosts`: `["*.example.corp"]`
- `otlpEndpoint`: `<your-collector>`

Rafael fills in the organization's UUID and its collector, swaps the example host pattern for his own, and adds the inference-provider keys for his cloud. On a Claude apps gateway, and before Claude Desktop 19.28495.0, he writes `allowedEgressHosts` under its earlier name, `coworkEgressAllowedHosts`.